**Common input fields for Claude Code hooks**

The common input fields are a set of JSON values that Claude Code passes to hook events on top of each event's own fields. A hook is a user-defined handler that runs automatically at a point in the Claude Code lifecycle. Three of the common fields are `session_id`, the current session identifier, `cwd`, the working directory at the moment the hook is invoked, and `hook_event_name`, the name of the event that fired. Command hooks read the JSON from stdin, and HTTP hooks get it as the POST request body.

```json
{
  "session_id": "abc123",
  "cwd": "/home/user/my-project",
  "hook_event_name": "PreToolUse"
}
```